Rana runs a small furniture shop, and most of her customers prefer to message her on WhatsApp. She wants to put some order into it: better message templates, a proper way for customers to agree to be contacted, and some idea of whether her campaigns work. She already uses Claude and wonders whether it can be equipped for this job.

WhatsApp Business Skills, a plugin by Automations.app listed in the Claude marketplace, is made for planning and optimizing WhatsApp Business messaging. According to its listing, it has skills for Cloud API readiness, templates, opt-in, customer support, WhatsApp Flows, click-to-WhatsApp ads, ecommerce, reporting and deliverability. Templates, opt-in and reporting match Rana's three concerns directly. To get the plugin, she opens its page at claude.com/marketplace/plugins/whatsapp-business-skills-automations-app and selects "Add to Claude".